**`claude mcp get` shows `[REDACTED]` for a plugin's server**

*I wanted to see how a Claude Code plugin launches its MCP server, but the output just says `Command: stdio`. How do I see the real values?*

The hiding is deliberate. `claude mcp get` conceals the values configured for a plugin's stdio or WebSocket MCP (Model Context Protocol) server, because they can carry credentials.

For a stdio server, it prints `Command: stdio` and each environment variable as `NAME=[REDACTED]`. For a WebSocket server, it prints `URL: ws` and each header as `<name>: [REDACTED]`, and `claude mcp list` shows `ws` in place of the URL.

To see what the plugin configured, find the plugin on disk and read its `.mcp.json` or `plugin.json`.